No API keys and no manual configuration are needed to connect a firm's Addepar portfolio data to Claude. The user authenticates with their Addepar account instead. This is the setup process given on the Claude marketplace for Addepar MCP, the connector through which investment professionals get answers grounded in their firm's Addepar data.